`roles/claude.user` and `roles/claude.admin` are the IAM roles to look for when `Google Cloud authentication failed` persists in Claude Code with Claude Models on Google Cloud (Anthropic managed) after credentials have been refreshed. The Google account or service account that runs Claude Code needs one of them on the project shown in the `GCP project` line of `/status`. That same project must have the `claude.googleapis.com` service enabled. You can ask a project admin to grant the role or to enable the service.